**`report_analytics` and `Getroutingresponse` in the Zoom Scheduler API**

`report_analytics` is the Zoom Scheduler API operation that reports analytics. `Getroutingresponse`, listed under the Routing Forms tag, is the operation that fetches a routing form response, and its path takes both a `formId` and a `responseId`. Both use GET, as recorded in the Scheduler reference of the partner-built Zoom plugin for Claude:

```
GET /scheduler/analytics                                     report_analytics
GET /scheduler/routing/forms/{formId}/response/{responseId}  Getroutingresponse
```